**Q: When Anthropic's Enterprise Frontier Safeguards monitoring spots a risk, how do we find out, and can it feed our security tooling?**

Automated safety monitoring creates a Safety Case for review when it finds a risk. Customers who manage the storage access cases from their cloud storage. As the company building on Claude, you can read cases through an API (where supported) or, if you manage the storage, from your cloud storage. Safety Cases can also be integrated with security information and event management systems. Access to the flagged inputs and outputs is narrower: only the team that manages the storage has it, and no one at Anthropic or the cloud provider sees inputs and outputs.